Short on time, a corporate development manager wonders why he shouldn't just receive the whole buyout spreadsheet in one go and review it at the end.

The lbo-model skill in the model-builder plugin of Anthropic's financial-services repository tells Claude never to present a completed LBO (Leveraged Buyout) model without having checked in at each section. Its reasoning is that catching a wrong cell reference where it originates is faster than tracing it backwards from a broken IRR, the internal rate of return.

Three related instructions shape the work. Errors found during verification get fixed before Claude moves to the next section. If the template's structure is unclear, Claude asks before proceeding. If the manager's requirements conflict with the template, Claude confirms which he prefers.